Every night a script that Hassan maintains runs Claude Code without a person at the keyboard and summarizes the day's commits. He wants his alerting to tell a suspended account apart from other sign-in failures, and his current approach is to search the output for English phrases.

Claude Code provides a structured error code for this case. In non-interactive mode, started with `-p`, and in the Agent SDK, a suspended Claude account is reported as:

```text
account_on_hold
```

Hassan can match on that code. When it turns up, the alert shouldn't tell the on-call engineer to sign in again with the same account, because the hold is on the account. It should point to https://claude.ai/restricted for details or an appeal. Versions before v2.1.235 reported a held account as `Login expired · Please run /login`.